**Telling a waiting task from a quiet one**

"Nothing new from Claude for 2 minutes", with the count rising, signaled in Cowork and Chat that two minutes had gone by with no output from Claude and no tool running. "Needs your input" meant instead that the task was waiting on the person. Both messages appeared on the activity status line, which Claude Desktop v4.23118.0 changed for third-party deployments on 2026-11-05.